Priya, a freelance technical editor, wrote a Claude Code skill for her house style on her desktop PC. Each time she travels, she emails the skill's folder to herself and unpacks it on her laptop, and the two copies keep drifting apart.

Claude Code 2.1.359 (January 5, 2027) added an upload that replaces this routine. She opens `/skills`, selects the skill and presses Ctrl+Y, which uploads it to her claude.ai account. She can then use it in claude.ai and in Claude Code on her other computers. The upload works for her own skills and for the project's skills.

The same release covered later edits. When a skill that she saved to her Claude account from `/skills` has changes on her computer, Claude Code shows a notice, and Ctrl+Y updates it with one key.